**I added a fourth service and a `ports` entry to the Compose file for our Claude Enterprise MCP tunnel. Can I still change it without a gap by running two projects side by side?**

Either addition rules it out. The no-gap method, which starts a second Docker Compose project before stopping the first, needs all four of these to be true:

1. The tunnel is below its tunnel client limit.
2. `docker-compose.yaml` has no service other than `setup`, `mcp-proxy` and `tunnel-client`.
3. The file has no `name`, `networks`, `ports`, `container_name` or named volume.
4. Your MCP servers don't use the first project's Docker network.

Your file fails the second and third. When any condition fails, deploy the standard way and accept the gap: stop `tunnel-client`, then recreate `mcp-proxy` and `tunnel-client` together.